# Decision guide: where an MCP client finds what it needs

Someone building a client for the Model Context Protocol (MCP), version 2026-07-28, deals with two kinds of object. A `Resource` describes an item that the server can read, and the result of a `resources/read` request delivers the item's data. Use the need to pick the field.

| Need | Where to look |
|---|---|
| A label for a resource in the UI | `title`, then `name` if there is no `title` |
| A label for a `Tool` that has no `title` | `annotations.title` if present, otherwise `name` |
| A string for programmatic or logical use | `name` |
| A hint that helps the LLM understand a resource | `description` |
| The data itself | `contents` in the read result |
| How long to cache a read | `ttlMs` in the read result |
| Who may share the cached copy | `cacheScope` in the read result |

The second row is the only exception to the display rule. For resources, a missing `title` leads straight to `name`, but tools give `annotations.title` precedence over `name`.

The last three rows refer to a response like this one:

```json
{
  "jsonrpc": "2.0",
  "id": "read-resource-with-ttl-example",
  "result": {
    "resultType": "complete",
    "contents": [
      {
        "uri": "file:///project/src/main.rs",
        "mimeType": "text/x-rust",
        "text": "fn main() {\n    println!(\"Hello world!\");\n}"
      }
    ],
    "ttlMs": 60000,
    "cacheScope": "private"
  }
}
```

The Rust source is the `text` of the one entry in `contents`. The hint `ttlMs` is expressed in milliseconds, and `"private"` limits reuse to the same authorization context. A `Resource` object has no `contents` field, so a client that needs the data sends `resources/read` with the URI.